**Sign-in where the app keeps only an account reference**

Among the in-app Entra ID sign-in flows of Claude Desktop on 3P with Microsoft Foundry, one leaves the credential with the operating system rather than the app. All that the app saves is a reference to the account that signed in, unlike the device-code and browser flows, where it stores an encrypted refresh token. This is the broker flow, available on Windows and macOS but not Linux.